**Questions and answers on MCP Multi Round-Trip Requests (SEP-2322)**

These answers describe the Model Context Protocol (MCP) proposal SEP-2322, created 2026-02-03, as it was accepted. The current MCP specification and its changelog are authoritative.

*My server sends sampling requests, and the proposal keeps discussing elicitation. Is my case covered?*
Yes. Elicitation serves as a proxy for any server-initiated request, meaning a request that the server sends to the client, and the discussion applies equally to sampling, for example.

*Is it limited to tool calls?*
No. Tool calls stand in for any client-initiated request, so the same reasoning holds for, say, resource or prompt requests. The mechanism is intended to be generic in both directions. The proposal does, however, specify a subset of client requests on which a server can send a server-initiated request.

*Is this an optional addition next to the old approach?*
The proposal describes Multi Round-Trip Requests as replacing the earlier way of sending server-initiated requests, and calls that a breaking change.

*My hosting environment cannot keep connections open for long. Does this help?*
That is one of its goals. SSE (Server-Sent Events) streams cause problems in many environments that cannot support long-lived connections, and the proposal reduces the HTTP transport's dependence on them.

*My tool spins up a VM and then needs the user to interact with it. What kind of tool is that?*
SEP-2322 calls it *persistent*, as it does a tool that accesses an agent, because state accumulates on the server. Such a server may build up a large amount of state before asking for more information and need to pick it up afterward, or it may keep processing in the background while it waits, which requires state to track that work.